A workspace member with no connected Claude account can still message Claude privately in Slack, and the organization pays, but only for a limited time. Slack guests don't get this. When the period ends, Claude Tag requests that they connect an account, which carries their one-to-one DMs from then on. Group DMs work differently: no connected account is required, and those per-person limits are not applied. Team and Enterprise organizations get this behavior while Claude Tag's `Who can tag Claude` setting is on its default, `Anyone in your connected Slack workspaces`.